# Six routes to a `passed` rating in Security posture results

Every control returned by the Compliance API's Security posture endpoint has a `rating`, its result, and a `status`, the reason for that result. Thirteen statuses are listed, each tied to one rating, and six of them lead to `passed`. They fall into three groups.

**The setting is sound.** On an automatic control, which compares a current value with a recommended value, `passed` means the value meets the recommendation, `matches_profile` means it is equal, and `exceeds_baseline` means it is stricter. A looser value gets `review`, which is rated `failed` and shown as Failed on the Security posture page. Despite the name, `review` has no connection to the attestation state `review_due`.

**The check fails, but the risk is accepted.** An attestation is a recorded human verdict on a control. With an accepted risk in effect, a failing automatic control gets `failed_check_accepted_risk`, and the page shows Passed. Accepted risks are the only attestations ever visible on automatic controls, and `attestation` is `null` while the check passes on the accepted value.

**A person vouched for a manual control.** Completed (`completed`) in effect gives `attested_completed`, and Accepted risk (`accepted_risk`) in effect gives `attested_accepted_risk`. Both show the attestation. Failed (`control_failed`) in effect gives `failed` with a `null` attestation. With nothing in effect, the status is `not_attested`, or `attestation_not_enabled` where nobody can attest.

The other seven statuses divide as follows:

| `rating` | `status` values |
| --- | --- |
| `failed` | `failed`, `review` |
| `not_attested` | `not_attested`, `attestation_not_enabled` |
| `descriptive` | `descriptive`, `not_applicable`, `not_evaluated` |

More values can be added. Count a control with an unfamiliar `status` by its `rating`, and read an unfamiliar `rating` as not Passed.